Mei runs a deployment pipeline for her team in the Model Context Protocol (MCP) project. It has worked smoothly for a long time, and when she hears that a central group now looks after shared tooling, she worries about being forced onto something new.

The charter of the MCP Infrastructure Working Group addresses her concern directly. It says the group should start with gaps and repeated manual work, and that infrastructure that works well should stay in place. Changes to an existing setup or to its ownership should be agreed with its owners, and changes to another team's infrastructure require agreement with the responsible owners. Taking over services or requiring migrations without the owners' agreement is out of scope for the group. As an owner of the pipeline, Mei would be part of any agreement to alter, move or hand it over.